**Glob Characters in Folder Names: srt on Linux, macOS and Windows**

Anthropic Sandbox Runtime (srt) reads a filesystem entry with `*`, `?`, `[` or `]` as a pattern, and also as a plain path when the part holding those characters exists. An entry written as `{ "path": "/work/*.env", "literal": true }` is "marked" and is only ever a path. Each platform leaves different cases uncovered.

| Platform | Existence is looked at | A folder created later counts from |
|---|---|---|
| Linux, macOS | when the command is wrapped | the next command |
| Windows | at `initialize()` | the next `initialize()` |

**Linux.** `allowWrite` and `denyWrite` take no patterns, so a pattern beneath a folder with such a name is skipped. `getLinuxGlobPatternWarnings()` names every unmarked write entry with those characters and every read entry whose pattern is skipped, whether or not the entry is applied as a path. The violation monitor is on a different schedule from the commands: it takes its lists at `initialize()`, so it does not learn of a later folder even though commands wrapped afterward take that folder into account.

**macOS.** An allow that is also the name of a path allows everything beneath that path, while its pattern allows only what it matches. Under `allowWrite: ["/work/*"]`, a command can create a folder named `*` in `/work`, or rename one to that, and from the next command on write everything in it. Under `allowRead`, the same move lets it read everything in the folder, whatever a `denyRead` pattern covers there.

**Windows.** Names cannot contain `*` or `?`, so srt skips a marked path that holds one. A UNC pattern gets the pattern reading alone, since checking what exists would mean asking the share.